An internal site-audit agent must count the images on a company's own marketing pages that lack captions. Reading the page and tallying by eye is slow, while a line of script could compute the answer.

The `javascript_exec` member of the browser use tool on Claude Platform (`browser_toolset_20260801`) runs its `text` input as JavaScript in the page context. The result is the value of the last expression, returned as text, so a script should end with the expression whose value is wanted. An optional `tab_id` defaults to the active tab.

The member is disabled by default and is offered to Claude only once enabled:

```json
{
  "type": "browser_toolset_20260801",
  "configs": {
    "javascript_exec": { "enabled": true }
  }
}
```

The script executes in the developer's own browser, not on Anthropic's side. Page content can contain text written to manipulate Claude, and Anthropic advises leaving `javascript_exec` disabled unless it is needed.